Custom Skills are Skills that a Claude user or their organization creates, as opposed to the built-in ones that Anthropic maintains. A Skill is a folder of instructions, scripts, and resources that Claude loads for a specialized task. Custom ones cover specialized workflows and domain-specific work: applying a company's brand guidelines to presentations, structuring meeting notes in a specific format, or running a quarterly variance analysis methodology. With the workflow codified, Claude follows the same steps every time.